On her first day, an intern signs in to the Claude for Government web portal without trouble but cannot send a message to Claude. She opens the **Usage** tab expecting to see how much she has left, and finds only the words "No seat tier assigned". She tries a different browser and gets the same result.

The message means she does not have a seat yet. A seat tier is the allowance package that an administrator assigns to a user, and it supplies the 5-hour and 7-day usage windows. Without a seat, there is no allowance for the page to show and she cannot send messages to Claude. The fix is to ask her organization owner to assign her one.